An intern on a platform team is handed a link to a repository and told to get familiar with it by Friday. He finds several Markdown and YAML files and does not know which to open first. In anthropics/claude-code-monitoring-guide, the GitHub repository of the Claude Code ROI Measurement Guide, the answer is `claude_code_roi_full.md`. That file is the complete implementation guide, and the README's Getting Started part sends readers there for detailed setup instructions, real-world examples and actionable insights for their organization. The other files are narrower: `docker-compose.yml`, `prometheus.yml` and `otel-collector-config.yaml` hold the Docker Compose and metrics collection setup, `sample-report-output.md` shows example reports, and `report-generation-prompt.md` is a prompt template. Reading the full guide first gives him the instructions for measuring return on investment (ROI) from Claude Code.